**Q: If my payroll data can't be pulled one week, report-builder just drops the labor line, right?**

No. The output template for the report-builder skill in Anthropic's small-business plugin tells Claude never to omit a metric silently, because a missing row reads as a data problem that the owner will go hunting for. The metric stays in the report, shown as "n/a" with the reason:

```
**Labor** — n/a (QuickBooks payroll accounts unavailable this run)
```

Every unavailable data source is then repeated once at the bottom, in a "Not available this run" line:

```
Not available this run: QuickBooks payroll accounts, Square (auth expired).
Everything else pulled clean.
```